A developer joining a team has been asked to build a small admin tool for the packaged skills her company keeps on the Claude platform. Before writing any code, she wants to know everything she can do with the successive revisions of a skill. The beta Skill Versions API, documented at platform.claude.com/docs/en/api/beta/skills/versions, covers this with five operations. All of them sit under the path `/v1/skills/{skill_id}/versions`, where `{skill_id}` identifies the skill:

```
POST   /v1/skills/{skill_id}/versions
GET    /v1/skills/{skill_id}/versions
GET    /v1/skills/{skill_id}/versions/{version}/content
GET    /v1/skills/{skill_id}/versions/{version}
DELETE /v1/skills/{skill_id}/versions/{version}
```

In order, these are Create Skill Version, List Skill Versions, Download Skill Version Content, Get Skill Version and Delete Skill Version. Her tool therefore needs five actions, and three of them also take a `{version}` value in the path.